Users who leave Claude Desktop open after a Claude apps gateway policy change keep their old configuration for settings that cannot apply live, `skillCreationEnabled` being one example. That state does not last indefinitely: once the default 24 hours pass, a restart dialog appears, and 2 minutes of inactivity lead the app to restart by itself. Before then, the cue to restart is a sidebar card labeled **Relaunch Claude Desktop**.